How much do caching and batching save on the Claude API, and how does cost per task compare by effort and by model? Those questions share a Claude Platform docs page with budget controls, guidance on using multiple models, and measured cost levers. A developer who wants to show the model the elapsed time and tell it that time matters should look there too. Fetch `https://platform.claude.com/docs/en/about-claude/models/optimizing-for-cost-and-intelligence.md`, the Cost Optimization page.